**Getting an appended instruction into the cached prefix**

An instruction appended partway through a Claude API conversation can be served from the prompt cache on later requests. Two approaches achieve this: advance the explicit breakpoint beyond the instruction on the following turn, or use the top-level automatic caching field, which advances it for you. This works because a mid-conversation system message, a `role: "system"` entry in `messages`, joins the unchanging history just as user and assistant turns do. Turn-scoped messages, the beta variant that clears at the next user message, are the exception.